Which repos, buckets, and domains does a user trust? The classifier behind Claude Code's auto mode gets the answer from entries that describe the user's environment. Those three kinds of resource are what the entries cover, according to Anthropic's Claude changelog. In Claude Code they are called the `autoMode.environment` entries, and the `/auto-mode-setup` command can draft them.